# Pull request description: add an onboarding record for EFS end customers (Amazon Bedrock)

**Summary.** We serve Claude to end customers through Amazon Bedrock and offer them Enterprise Frontier Safeguards (EFS), which keeps retained prompts and responses in customer-controlled storage. EFS onboarding happens separately for every end customer, so this change adds one tracking record per customer.

**Gates before a record starts**

- The customer's S3 bucket and KMS key must be chosen or set up.
- Customers who already have a user profile, buy API access from us, or serve Claude to their own customers are flagged. They are other kinds of end customer, with separate guidance to read before the standard steps.

**Fields and prefix validation**

| Field | Expected prefix |
| --- | --- |
| Eligibility list ID | `elst_` |
| User profile ID | `uprof_` |
| ID from a successful project-to-profile link | `bewo_` |

**Eligibility details stored.** Each list version returned by the Anthropic Python SDK's beta call carries an ID, a file size and a hash, and we record all three:

```python
page = client.beta.user_profiles.eligibility_lists.list(
    policy="efs_edc_20261119",
    limit=1,
)

for version in page.data:
    print(version.id, version.file.size_bytes, version.file.sha256)
```

The lookup runs on the downloaded list. Our Anthropic account team has a script for it, and a customer who is not found is marked "ask account team."

**Approval gate.** A record cannot advance past profile creation until Anthropic approves the profile. We retrieve it and require `programs.efs.status` to be `active`:

```python
profile = client.user_profiles.retrieve(profile_id)
print(profile.programs)
```

Reviewers porting this check to Go or C# should use `Programs.Efs.Status`.